# Decision guide: changing something partway through a Claude Fable 5.2 conversation

When your code assembles Messages API requests for `claude-fable-5-2`, the rule is append-only history: add to the end and leave earlier content alone. Each `thinking` block is checked against the `system` prompt, `tools` and messages before it, and by default a mismatch returns a 400 error. Find your goal below.

**You want new instructions or different tools.** Leave the top-level `system` and `tools` as they were at session start. Make the change with a mid-conversation `role: "system"` message, provided your platform offers them.

**You want a shorter context.** Trim on the server, with compaction or context editing, and don't rewrite the `messages` array yourself.

**You want deeper or lighter thinking from here on.** The effort parameter controls that depth. Choose a per-message effort `role: "system"` message over a new `output_config.effort` value between requests, so prompt cache hits are preserved. Per-message effort is a beta feature, usable only on platforms that support it.

**You need a particular tool called on this turn.** Claude Fable 5.2 rejects forced `tool_choice`. Keep `{type: "auto"}` and append a system message after the latest `user` turn, where supported. Name the tool, state that the call is required, and tell Claude to open its response with it. What guarantees the schema depends on the organization:

| Organization | Schema handling on Claude Fable 5.2 |
|---|---|
| No customer-managed encryption keys | `strict: true` on the tool, or JSON outputs |
| Customer-managed encryption keys | Neither is available; keep `auto` plus the instruction and validate the input in your code |